**Could you walk me through what happens, start to finish, when I give `/hookify` an instruction?**

The hookify plugin's `/hookify` command file lays out an example. The user types "/hookify Don't use rm -rf without asking me first". The file directs Claude to ask "Should I block this command or just warn you?" After the user selects "Just warn", Claude is to create `.claude/hookify.dangerous-rm.local.md`:

```markdown
---
name: warn-dangerous-rm
enabled: true
event: bash
pattern: rm\s+-rf
---

⚠️ **Dangerous rm command detected**

You requested to be warned before using rm -rf.
Please verify the path is correct.
```

The frontmatter has no `action` field, because `warn` is the default. The text below the frontmatter is the warning message. The example ends with the confirmation "Created hookify rule. It's active immediately - try triggering it!"